Intuit TurboTax built an AI financial assistant powered by Claude that generates tax explanations for millions of customers. Anthropic's article "Building AI agents for financial services", dated October 30, 2025, described the explanations as clear and accurate. It also reported that the AI-powered experiences achieved higher customer ratings than the non-Claude experiences in the previous tax season.